**I'm new to Lightfield and assumed its Claude plugin was basically read-only, like a search box for my CRM. Is that all it does?**

No, it goes beyond search. The Lightfield plugin lets you access and manage your Lightfield CRM (customer relationship management system) directly from Claude, and that includes creating and updating records as well as searching them. Its Claude marketplace listing names six kinds of records: accounts, contacts, opportunities, notes, tasks and lists. All of this happens through natural language, so you could ask Claude to find a contact, create a note or update an opportunity in ordinary sentences.